**Overheard at planning: where should the browser automation live?**

Two engineers are scoping a Python service in which Claude reads train timetables from websites through the Claude API.

**Priya:** Could we put this in Managed Agents?

**Tom:** Not with the browser use tool. It isn't available in Managed Agents. It's a client-side tool, meaning our application runs the browser and Claude drives it through the calls it makes.

**Priya:** Does that restrict our choice of model?

**Tom:** Somewhat. It runs on Claude Opus 4.8 and later, Sonnet 5 and later, Haiku 5.5, and the Fable and Mythos models. Claude Sonnet 5.6 is inside that range.

**Priya:** What goes into the request? I assume a name and a beta header.

**Tom:** Neither. We add one entry to `tools`, without a `name`, and send no beta header:

```json
{"type": "browser_toolset_20260801"}
```

That single entry gives Claude the member tools, the individual actions like `navigate` and `screenshot`.

**Priya:** Then we write a loop that executes each action.

**Tom:** We can, but in Python and TypeScript the recommended starting point is the SDK's browser toolset class. The SDK's tool runner can drive that class, so we wouldn't handle every call by hand.

**Priya:** You said no beta was involved.

**Tom:** Those are two separate things. The tool type `browser_toolset_20260801` needs no beta header. The SDK class built for it is in beta, and so is the tool runner. I'd record both in the ticket so nobody mixes them up.

**Priya:** Fine. We host the browser ourselves, use Claude Sonnet 5.6, and prototype with the Python class first.